**Writing the smoke test for a newly attached bucket**

A smoke test for a gardening-advice chatbot reuses whichever API key is in the developer's shell and replays real user messages. On its second run it fails with a 503, and the script gives up. Three things need changing.

The test is meant to confirm customer-owned storage, the Enterprise Frontier Safeguards (EFS, in beta) option that keeps a workspace's Sealed Safety Data in your own cloud bucket. On Claude Platform, the test requests must use a credential for the workspace that has the bucket. They must also contain no sensitive data, so invented questions about tomatoes replace the replayed messages.

The third change is a retry. If Messages API requests to the workspace return a 503 error with the code `storage_not_ready`, try again in a minute.